Dana, an administrator, notices that a connected server which had been blocked for everyone in the organization is in use again. Among many ordinary permission edits, she wants to find the one change that unblocked it.

The Compliance API activity feed (`GET /v1/compliance/activities`) marks that change. The `mcp_tool_policy_updated` activity records that the permission restriction for an MCP (Model Context Protocol) tool was set or cleared, and its optional `action` field is `"reenabled"` when the change lifted the organization-wide block on the server, the block that a HIPAA configuration places. For any other restriction change, `action` is unset; `"unspecified"` is also a possible value.

Dana filters with `activity_types[]=mcp_tool_policy_updated`, keeps the records where `action` equals `"reenabled"`, and reads `actor`, `mcp_server_name` and `created_at` to see who lifted the block, on which server, and when.